**A failed release check blocks an MCP tunnel install**

Never install or run a Claude Enterprise MCP tunnel chart or image that failed release verification with cosign, the tool that checks the release's signatures. Match the printed error to its fix instead. One error is resolved on the network side, by permitting the verifying machine to connect to `tuf-repo-cdn.sigstore.dev` or by moving the verification to a different machine. cosign reports that case as `tuf refresh failed`.